Working with PowerShell build scripts, Gustavo wants his failure dashboard to show an exit code for each broken command. Most entries parse correctly, but now and then his parser crashes because it finds no number.

His data comes from a Claude Code `PostToolUseFailure` hook, which receives an `error` string when a tool that started executing fails. For the Bash and PowerShell tools, a command that ran and exited yields a first line of the form `Exit code N`. Whatever the command printed follows as a single block, with stdout and stderr interleaved, so the two streams do not arrive separately.

The crashes have a likely cause. When Claude Code could not start the shell process itself, the payload may hold only a bare failure message with no exit-code line. Gustavo's parser should check for the `Exit code` line first and handle its absence.